Anthropic asks for a request's ID when a developer reports that request, and the Claude API supplies the ID in the `request-id` response header. Reading it with the Anthropic Java SDK involves a raw response. Put `withRawResponse()` in front of `create(params)` so that the call yields an `HttpResponseFor<Message>` (package `com.anthropic.core.http`). Since the header comes back wrapped in an `Optional<String>`, the example prints it only when a value is present. The method that retrieves it is `requestId()`.

```java
HttpResponseFor<Message> raw = client.messages().withRawResponse().create(params);
raw.requestId().ifPresent(id -> System.out.println("request-id: " + id));
```